# Code review: a lead-extraction request ported from Ruby to PHP

The pull request moves a structured outputs call from the Claude Ruby SDK to the Claude PHP SDK. Structured outputs make Claude's response follow a JSON schema, sent here as a raw associative array. The reviewer asked for three corrections, and the merged code looks like this:

```php
use Anthropic\Messages\OutputConfig;
use Anthropic\Messages\JSONOutputFormat;

$client = new Client();

$message = $client->messages->create(
    maxTokens: 1024,
    messages: [
        ['role' => 'user', 'content' => 'Extract the key information from this email: ' . $email],
    ],
    model: 'claude-opus-5-6',
    outputConfig: OutputConfig::with(format: JSONOutputFormat::with(schema: [
        'type' => 'object',
        'properties' => [
            'name' => ['type' => 'string'],
            'email' => ['type' => 'string'],
            'plan_interest' => ['type' => 'string'],
            'demo_requested' => ['type' => 'boolean'],
        ],
        'required' => ['name', 'email', 'plan_interest', 'demo_requested'],
        'additionalProperties' => false,
    ])),
);
```

**Argument names.** The draft kept Ruby's `max_tokens` and `output_config`. PHP's `create()` takes camelCase named arguments, so they became `maxTokens` and `outputConfig`, sitting beside `model` and `messages`.

**Imports.** The two `use` lines were absent. `Anthropic\Messages\OutputConfig` and `Anthropic\Messages\JSONOutputFormat` are the classes that carry a raw schema.

**Format type.** The Ruby original wrote `type: "json_schema"` in its format hash, and the author tried to carry it over. The PHP call `JSONOutputFormat::with(schema: ...)` is given just the schema, as is Rust's `JsonOutputFormat::new(...)`.

The schema itself was approved unchanged. It declares an object with three string properties and the boolean `demo_requested`, lists every one of them as required, and closes the object with `additionalProperties` set to `false`.

The author mentioned that a Rust port is next. The reviewer noted its equivalents: `Client` comes from `anthropic`, while `JsonOutputFormat`, `MessageCreateParams`, `MessageParam`, `Model` and `OutputConfig` come from `anthropic::types::messages`. `Client::from_env()?` builds the client, and `client.messages().create(params).await?` sends the request.